Before writing any application code, a developer planning a lost-and-found service for a transit agency wants to see from the terminal whether Claude can turn a rider's message into clean fields. Typing nested JSON with all its quotes and braces is slowing the experiment down.

The `ant` CLI for Claude Platform accepts the request body as YAML. To request JSON outputs, the structured outputs feature that makes the response follow a schema, the developer passes `ant messages create` a body with `model`, `max_tokens`, `messages` and `output_config`. Under `output_config`, `format` holds `type: json_schema` and the `schema`. A heredoc supplies it:

```bash
ant messages create <<'YAML'
model: claude-opus-5-6
max_tokens: 1024
messages:
  - role: user
    content: Extract the details. I left a blue umbrella on the number 12 bus.
output_config:
  format:
    type: json_schema
    schema:
      type: object
      properties:
        item: {type: string}
        route: {type: string}
      required: [item, route]
      additionalProperties: false
YAML
```

The JSON comes back in the response's text content block.